# Interview practice: the API version string on Amazon Bedrock

**Prompt.** One service calls Claude on Bedrock's `bedrock-runtime` endpoint with Boto3, AWS's Python SDK, and another uses the Anthropic Rust SDK. Where does each put `bedrock-2023-05-31`?

**A strong answer** separates body from header. The Boto3 author builds the JSON and includes `anthropic_version` in it:

```python
import boto3
import json

bedrock = boto3.client(service_name="bedrock-runtime")
body = json.dumps({
    "max_tokens": 256,
    "messages": [{"role": "user", "content": "Hello, world"}],
    "anthropic_version": "bedrock-2023-05-31",
})
response = bedrock.invoke_model(body=body, modelId="global.anthropic.claude-opus-5-6")
print(json.loads(response.get("body").read()).get("content"))
```

In Rust the string becomes a default header on the client:

```rust
use anthropic::{
    platforms::bedrock,
    types::messages::{MessageCreateParams, MessageParam},
};

#[tokio::main]
async fn main() -> anthropic::Result<()> {
    let client = bedrock::ClientBuilder::from_env()
        .region("us-west-2")
        .default_header("anthropic-version", "bedrock-2023-05-31")
        .build()?;

    let params = MessageCreateParams::builder()
        .model("global.anthropic.claude-opus-4-6-v1")
        .max_tokens(256)
        .messages([MessageParam::user("Hello, world")])
        .build();
    let message = client.messages().create(params).await?;
    println!("{}", message.text());
    Ok(())
}
```

**Follow-up: when is the Rust header mandatory?** It is required for models numbered 4.6 or lower, such as Claude Opus 4.6 here. The latest Anthropic SDK sends API version `2026-10-21` by default, these models don't support it on Bedrock, and the request can fail with a 400 error.

**Follow-up: does that default reach Boto3?** No. It doesn't apply to `InvokeModel` calls made through an AWS SDK, where the caller sets the version.

**Follow-up: where do the Rust credentials come from?** `from_env()` uses the default AWS credential providers, such as `~/.aws/credentials` or the `AWS_ACCESS_KEY_ID` and `AWS_SECRET_ACCESS_KEY` variables.

**Follow-up: what must be checked before running the Python?** Claude Opus 5.6 is a Covered Model, so its data retention requirement must be met first.